An essay-feedback service turns on multi-agent behavior by sending only the type line, and the developer needs to know which parts that leaves on and which off. In Claude Managed Agents (beta, header `managed-agents-2026-04-01`), the agent's `multiagent` field of type `multiagent_20261001` has three optional members with different defaults. Both `workflows` and `subagents` default to enabled, while `advisor` defaults to disabled.

Omitting all three therefore gives workflows and subagents but no advisor. To keep subagents and drop workflows, the developer has to disable workflows explicitly:

```json
"multiagent": {
  "type": "multiagent_20261001",
  "workflows": { "type": "disabled" }
}
```

Getting an advisor takes the opposite step, plus one more field, because an enabled `advisor` requires a `model`:

```json
"advisor": { "type": "enabled", "model": "claude-opus-5-6" }
```

Sending `{"type": "enabled"}` alone for `advisor` leaves out that required field.